**Why a finding's id can differ**

When the line that a finding points to moves, the finding's id changes with it. Anyone who follows the findings of an attack surface analysis by id should keep that condition in mind. In the Claude Security plugin for Claude Code, which runs the analysis, the id in question is named `claudeSecurityPluginFindingId`.